Firmware configs for hobbyist 3D printers come out of an agent that runs on an inexpensive Claude model. It occasionally makes a poor call on an unusual board, and the maintainer would like a smarter model on standby for those moments.

This is the advisor pattern: a cheaper executor model runs the agent loop and consults a frontier Claude model on hard decisions. It pays under two conditions. The capability gap between the two models must be wide, and the executor must actually consult.

Two benchmarks come before any wiring. First, sweep effort on the executor to see what higher settings buy. Second, price the stronger model alone in cost per completed task. On Anthropic's coding benchmark, the flagship pairing landed about on the executor model's own effort curve, so the advisor bought roughly what more effort did. The maintainer adds the advisor only if it beats both baselines on the firmware eval.